The current code execution tool versions on the Claude API (`code_execution_20250825`, `code_execution_20260120` and `code_execution_20260521`) are backward compatible with the legacy Python-only version, `code_execution_20250522`. All existing Python code execution continues to work exactly as before, and existing Python-only workflows require no changes. The response block types do differ from the legacy ones, so code that parses responses programmatically still calls for review.